Priya, a platform engineer, is retiring an old monitoring backend. Her organization still has an entry on the Claude side that sends tracing data to that backend, along with the list of workspaces attached to it, and she wants both gone in one step.

The Claude API's Delete a Telemetry Destination endpoint does this. A telemetry destination is a place the API sends spans to, and each destination has a workspace list naming the workspaces it covers. The request is:

```
DELETE /v1/organizations/telemetry_destinations/{destination_id}
```

One call deletes the destination and its workspace list together, so Priya does not need to clear the list first. She should be sure of the ID before sending the request, because a deleted destination can't be read, listed, or restored.